Asking a regulatory chemistry, manufacturing and controls (CMC) question in plain language and getting an answer with references is the use case for one Clarivate-powered connector for Claude. Its marketplace listing says the answers are accurate and backed by authoritative regulatory sources. Access is to subscribed and licensed content, and the listing says complex guidance can be navigated directly within Claude. The connector is the Cortellis CMC Intelligence MCP.